An interface that shows users a summary of the model's reasoning goes blank after moving from Claude Haiku 4.5 to Claude Haiku 5.5 unless the request changes. Empty thinking text is the Claude Haiku 5.5 default: a block includes its `signature`, while its `thinking` field holds nothing. Summaries return once the Messages API request sets `thinking: {"type": "adaptive", "display": "summarized"}`.